Too many setups and too little budget: that is the position of a developer accelerating a museum audio-guide script writer on the Claude API. He plans to skim early results and drop whatever looks weak.

A measured latency search, which weighs many changes on an eval, does include a quick first pass over the model configurations (combinations of model, effort and thinking), but its terms are fixed before any comparison. He writes down the test for what counts as a difference in seconds between two configurations. For the quick first pass he also records two more things: the subset of tasks it uses, and the margin under the quality bar at which a configuration is dropped. An example margin is the quality noise plus a few points, where the noise comes from running the current setup twice side by side.